Managing Model Routers, managing existing real-time avatars and inspecting recorded routing decisions are tasks that a user can carry out with one plugin from the Claude marketplace on claude.com. The condition is a connection to the user's Runway Dev account. The avatars in question are existing ones, and the routing decisions are those already on record. This plugin is called Runway Dev.